The README of `ai-governance-legal`, the AI Governance Plugin in Anthropic's claude-for-legal repository, states the status of what the plugin produces: "Every output is a draft for attorney review — cited, flagged, and gated — not a legal conclusion." It then divides the work in two. The plugin reads the documents, applies the team's playbook, finds the issues and drafts the memo. A lawyer reviews, verifies and decides.